`repositories` holds a Claude Tag Bundle's write access entries, and `read_only_repositories` holds the entries Claude can only read. The Claude Tag API (beta, Claude Enterprise only) can return both with nothing in them:

```json
{
  "type": "bundle_repositories",
  "bundle_id": "capp_011CZkZjLP1cWxj5EtMmdgbq",
  "repositories": [],
  "read_only_repositories": []
}
```

This response doesn't prove that the Bundle has no GitHub access. The lists leave some access out, and a Bundle in this state can still reach, for instance, repositories that belong to a personal account.